A classroom aide checks a teacher plan against the printed worksheets and wants them to match exactly, with no promised diagram missing from a student's page. How is that agreement meant to be kept?

The math reference of the `k12-lesson-differentiation` skill in anthropics/k12-teacher-skills tells Claude to write the plan's Worksheet tasks row LAST. For each tier, Claude reads the final worksheet top to bottom and names every printed task in order: problems by number with their printed scaffolds, as in "P1 (tape diagram + frame), P2 (frame), P3", then add-ons by heading, exit ticket, "If you finish early" anchor task, and Reflect prompt.

Nothing unprinted may be named, such as "on request" supports or a dropped organizer, and no cell is copied from another tier. Items are listed, not restated; the reference says restating worksheet content in this line is the most common length overrun.